Ahead of election night, a wire service forecasts that its live-results explainer will need more Claude capacity than the top standard usage tier, Scale, provides. The engineering manager has no higher standard tier to move to and asks where to turn.

Limits above the Scale tier belong to the Custom tier. On the Claude API, the route is to contact sales through the Rate limits page in the Claude Console (`platform.claude.com/spending/rate-limits`).

The route differs if the explainer runs on Claude Models on Google Cloud (Anthropic managed) or Claude Platform on AWS. There, the manager uses **Request higher limits** on the same Rate limits page, if that option is shown. On those two platforms the page displays **Custom tier** for every organization regardless of its usage tier, so the label alone doesn't mean higher limits were granted.